The webinar "AI agents in the Enterprise," presented by Anthropic and Box, showed the latest innovations with Sonnet 3.7, an Anthropic model, in action. It also covered a change of direction at Box: the company was reimagining its roadmap to focus on enterprise AI agents. Ben Kus, CTO at Box, was a featured speaker alongside Michael Gerstenhaber and Barry Zhang of Anthropic.